# Four mistaken assumptions about Claude Opus 5.6

**"The 300k batch output header covers the newest Opus model."** The beta header `output-300k-2026-03-24` raises output to as many as 300k tokens on the Message Batches API, but for a named set of models: Claude Opus 5.5, Opus 5, Opus 4.8, Opus 4.7, Opus 4.6, Sonnet 5.5, Sonnet 5, Sonnet 4.6 and Haiku 5.5. Claude Opus 5.6 does not appear in that set.

**"A prompt cache read is always a tenth of the input price."** Ten percent is the rate only for models outside two cheaper groups. Claude Opus 5.6, Opus 5.5, Sonnet 5.6 and Sonnet 5.5 charge 5% of base input, while Claude Fable 5.2, Mythos 5.2, Fable 5.1 and Mythos 5.1 charge 2.5%.

**"Current models share the same defaults."** The effort parameter, which steers how much a model thinks, starts at `high` on Claude Fable 5.2 and at `medium` on Claude Opus 5.6, Sonnet 5.6 and Haiku 5.5 (Claude API defaults). Reliable knowledge cutoffs split differently: October 2026 for Opus 5.6 and Sonnet 5.6, June 2026 for Fable 5.2 and Haiku 5.5. Adaptive thinking is always on for Fable 5.2, Opus 5.6 and Sonnet 5.6; Haiku 5.5 is adaptive without the "always on" label.

**"One model string works everywhere."** `claude-opus-5-6` is right for the Claude API, Claude Platform on AWS, Microsoft Foundry, and both the Google managed and Anthropic managed forms of Claude Models on Google Cloud. Amazon Bedrock (bedrock-runtime) expects `global.anthropic.claude-opus-5-6`, and Foundry also demands the **Hosted on Anthropic** hosting option.